**`inspection-to-capa` without a CMMS connector**

The `inspection-to-capa` skill in Anthropic's Claude for Manufacturing plugin treats the lack of a live connector to a CMMS (computerized maintenance management system), whether Limble or any other, as minor. Maintenance history arrives in the same scheduled export as everything else, and the maintenance-correlation check runs on it unchanged. What changes is freshness. The skill tells Claude to name maintenance explicitly as an export-sourced input in the evidence appendix rather than let it read as live, since a repair logged after the last export will not be on the timeline at all.